Regular expressions that scrape a command's printed summary are how a wine-subscription company currently gets Access Transparency verification results into its log pipeline, and they are brittle.

Adding `--json` to `axt-verify` removes the need for them: the tool emits the same report as one JSON object on each line. `axt-verify` is Anthropic's verifier for the Access Transparency transparency log, which is in beta.

In either format, the report contains the origin (the log's fixed name for the organization), the tree size and root hash of the checkpoint it verified, the tree size the append-only check started from, and a count of events by outcome. The four outcomes are Verified, Pending, Not logged and Failed. Verified has a precise meaning: a leaf, the log entry rebuilt from the event as served, is committed at that event's index in the signed log.